**Q: My sign-in to our company's org ran out, but I have `ANTHROPIC_API_KEY` set and our machines use `allowedAdminConsoleOrgUUIDs`. Claude Code should just switch to the key, right?**

It won't. On a computer with `allowedAdminConsoleOrgUUIDs` in its managed settings, an ended sign-in to your organization stops Claude Code from starting, and having an API key doesn't change that. Claude Code stays blocked until you take one of the steps for an ended sign-in. The key is used in a different state: when you've never signed in, or after you've run `claude auth logout`, Claude Code uses `ANTHROPIC_API_KEY`, `ANTHROPIC_AUTH_TOKEN`, or `apiKeyHelper`, unless your admin has also set `enforceAnthropicSignIn` in the managed settings.